**Go or Wait: A Decision Guide**

The `ai-readiness` skill, part of the private-equity plugin in Anthropic's anthropics/financial-services repository, sorts each portfolio company into Go or Wait using three gate questions.

*Before the gates.* If the portfolio materials do not make it obvious, Claude asks how long the hold period has left to run at each company, because AI payback matters less 12 months from exit. It also asks whether any company in the portfolio has already deployed something that worked.

*Gate 1: Is the data there?* Answer yes only if the company can produce a clean input for the use case, such as a customer list, an invoice feed or a contract repository, without first running a 6-month data project.

*Gate 2: Is there an owner?* The test is a person on the management team who will drive the work. A sponsor who will "support" it does not pass.

*Gate 3: Can we pilot in 30 days?* The pilot should involve one team, one workflow and off-the-shelf tooling. The skill gives a verbal test: an answer that begins "first we'd need to..." shows the use case is not a quick win.

*The verdict.* Three yes answers produce Go. A single no produces Wait, accompanied by a note on what would unblock it.

*Where verdicts appear.* The skill's one-page output for the operating partner gives each company a one-line Go or Wait. Opportunities that looked good on paper yet failed a gate go under "What we're NOT doing", which spares the operating partner from reopening them each quarter. The same page carries the top 5 opportunities with owner and 30-day first step, 2-3 replays (plays that hit multiple companies at once), and aggregate EBITDA contribution divided into Year 1 quick wins and Years 2-3 scale.